Ben runs a bakery and uses a short prompt asking Claude for a one-sentence description of a pastry. After hearing that labeled angle brackets make prompts better, he put them around the pastry's name, saw almost no change in the results, and now wonders whether he did it wrong:

```
Write a one-sentence description of this pastry.

<pastry_name>
almond croissant
</pastry_name>
```

His XML tags are written correctly. Adding them to a simple prompt might not produce dramatic improvements. The tags are delimiters that help Claude understand a prompt's structure and intent, and they are most useful when a prompt carries a lot of data, mixes distinct types of content, needs obvious boundaries, or inserts text that might be confused with the instructions. A prompt combining Ben's recipes, supplier notes and customer reviews would be that kind of case.